Writing a plugin's installation setting through the beta method or command in Anthropic's SDK libraries or `ant` CLI used to be called `set`; from 2026-12-14 it carried the same name as outside beta, `update`. SDK beta callers also found that the target of an installation setting had no `organization_member` variant anymore, and beta plugin calls dropped the header `ce-plugins-2026-09-01` because the API had stopped requiring it. These changes came with `ant` 2.20.0, the release that supported plugins and plugin marketplaces outside beta.